Showing the finished answer to a multi-document question in a Jupyter cell takes one line of Python, using `display` and `HTML` imported from `IPython.display`:

```python
display(HTML(f'<p style="font-size:20px">{response.response}</p>'))
```

Here `response` is the object returned by `await sub_question_query_engine.aquery(...)`, and its `response` attribute contains the final text. The object being queried is a LlamaIndex `SubQuestionQueryEngine`, which breaks a complex query into sub-questions. This display step comes from the Claude Cookbook notebook on that engine, published March 1, 2024, where the configured model is `claude-opus-5-5`.